A nightly PHP script for a real estate agency asks Claude to summarize new listings. The developer has been dumping the whole response object to the terminal and copying the summary out by eye, and now he wants the script to print only the prose.

With the Anthropic PHP SDK, the reply from Claude's Messages API is found in `$message->content`, a collection of content blocks. The blocks that hold words are instances of the class `Anthropic\Messages\TextBlock`. An `instanceof` check picks them out during the loop, and the `text` property of each one holds the words to echo.

```php
use Anthropic\Messages\TextBlock;

foreach ($message->content as $block) {
    if ($block instanceof TextBlock) {
        echo $block->text . PHP_EOL;
    }
}
```

The `$message` variable is the value returned by `$client->messages->create(...)`.